**Can the Anthropic Console write a prompt for me if I only know roughly what I want done?**

Yes. The Anthropic Console has a built-in prompt generator: you describe your task, and Claude generates a high-quality prompt for it. Anthropic's example of a task description is "Triage inbound customer support requests". According to the company's July 9, 2024 announcement, the generator was powered by Claude 3.5 Sonnet. Anthropic's point was that writing a great prompt can be as simple as describing the task to Claude.